**The advisor model in a budgeted session**

The advisor is set in an agent's multiagent configuration in Claude Managed Agents (beta). When the session has a budget, a hard dollar cap on its spend, each advisor consultation counts against the same cap the threads share, priced at the advisor model's rates. That pricing imposes a condition at creation: the advisor's model needs a public list price. If it has none, creating the budgeted session fails with a 400 error stating that no list price is available for the model.